As a named argument given directly to `$client->messages->create(...)`, `cacheControl:` works at the level of the whole request in the Anthropic PHP SDK. It auto-places the prompt cache marker on the last cacheable block. This is the alternative to manual placement, in which the developer adds a key such as `'cacheControl' => ['type' => 'ephemeral']` to a chosen block, for instance the last text block of `system:`.